"Get artifact metadata" is an endpoint of the Claude Compliance API that describes one artifact version, selected by the `artifact_version_id` in its path.

```
GET /v1/compliance/apps/artifacts/{artifact_version_id}
```

Its response holds metadata only and leaves out the content body. A caller who wants the artifact body has to request it from the sibling `/content` endpoint, which is the same path with `/content` appended.